**I've exported our identity provider roster. How do I reconcile it with a Claude Enterprise group?**

*I know which group I care about and have its ID. What calls do I need?*

Two Admin API endpoints cover it. Fetch the group's members, paging through to the end of the list, and compare their emails with your roster:

```
GET /v1/organizations/rbac_groups/{rbac_group_id}/members
```

For each person who should no longer be in the group, send:

```
DELETE /v1/organizations/rbac_groups/{rbac_group_id}/members/{user_id}
```

The read needs the `read:rbac_groups` scope, and the delete needs `write:rbac_groups`. Check the group's origin before deleting: a `scim` group is provisioned by your identity provider, which owns its membership, so remove the person in the identity provider instead of calling the API.